**First subscription in MCP Events, no cursor yet. What do I send?**

Send the event name, its arguments and a `null` cursor. A cursor is a position in the event stream, and in MCP Events (the Model Context Protocol extension, in Beta) `null` means "start from now". In poll mode, for example, the first call has this shape:

```
events/poll {name, arguments, cursor: null}
```

The delivery mode you subscribe with has to be one that the event type lists. `events/list` reports this in each event type's `delivery` field, so check there before choosing between poll (`events/poll`), push (`events/stream`) and webhook (`events/subscribe`).